**The `86400` issuer value for Entra tenants with two workload types**

`86400` is the `max_jwt_lifetime_seconds` value for an Anthropic federation issuer whose Microsoft Entra tenant reaches the Claude API in two ways: from Azure Kubernetes Service (AKS) pods using Entra Workload Identity, and from managed identity workloads. It covers both paths, including managed identity tokens that carry up to 24 hours between `iat` and `exp`. The cost is exposure, because a leaked Entra token remains exchangeable for longer when the issuer accepts a longer lifetime.

```json
"max_jwt_lifetime_seconds": 86400
```